`linkedin-campaign-build` is one of six skills in the Claude marketplace plugin LinkedIn Ads Skills by PaidSync.ai. Its listing says it plans a complete LinkedIn campaign from a short brief. The plan includes the campaign group, the objective, and targeting by job title, function, seniority, company and industry, together with exclusions and audience size.